Before approving time for a Claude Code plugin, a product lead at a publishing firm wants a plain list of what kinds of help can be packaged for Claude. The skill-development skill, part of Anthropic's plugin-dev toolkit, names four things that skills (modular packages extending Claude's capabilities) provide:

1. Specialized workflows: multi-step procedures for specific domains.
2. Tool integrations: instructions for working with specific file formats or APIs.
3. Domain expertise: company-specific knowledge, schemas and business logic.
4. Bundled resources: scripts, references and assets for complex and repetitive tasks.

She can sort her team's ideas against this list. The editing sequence for a manuscript is a workflow, handling a particular file format is a tool integration, the firm's catalog schema is domain expertise, and a script for a repeated chore is a bundled resource.